**The Memory store extension for the Linear bridge**

Memory store is the extension that gives the Linear × Claude Managed Agents bridge cross-session persistence. Setup has three steps. Add a `memory_stores/<name>.yaml` file. Apply it with `ant apply`, which records the store in `claude-lock.json`. Then pass the store as a resource on `sessions.create`, using the store's ID from `claude-lock.json`. The `...` below stands for the remaining fields of the entry.

```
resources: [{type: "memory_store", ...}]
```